**Every request fails, yet nothing looks broken**

After you deploy a new self-issued server certificate on an MCP tunnel in Claude Enterprise, all requests can fail while the tunnel stack shows no sign of trouble. One cause is a certificate that the tunnel doesn't trust, which the proxy has no way to detect. To stay out of this state, run the server certificate check on each certificate that you issue before deploying it, and stop a renewal when the new certificate doesn't pass.